**`session.error` for workload authorization grants**

A Claude Managed Agents session emits a `session.error` event when a workload authorization grant (a beta `wag` credential that lets an agent authenticate as itself) fails while the session is connecting to the MCP server. The turn continues without that server's tools. The error type identifies the cause:

- `mcp_authentication_failed_error`: the grant or the token was refused.
- `mcp_connection_failed_error`: the token endpoint is unavailable.